A sign-in frequency policy, a type of Microsoft Entra Conditional Access policy, is the usual reason members of Claude's Microsoft 365 connector get asked to reconnect on a regular cycle. The connector's normal expiry is 90 days, so the telltale sign is a reconnect prompt that returns much more often than that. It is one of three ways a Conditional Access block on this connector shows up, alongside a failure at connection time and an error during tool use.